Saving a clean version before making additional changes is the last of five steps that close out a populated three-statement template. The earlier four are switching through every scenario, where scenarios exist, to see that checks hold in each case; resolving or documenting any #REF!, #DIV/0!, #VALUE! or #NAME? errors; looking for leftover placeholder values so that no input cell stays unfilled; and checking that all tabs use consistent units. Together they form Step 6, Final Review, of the 3-statement-model skill that Anthropic ships in its model-builder agent plugin.